A consultant named Priya worries that automatically generated slides and spreadsheets will look like rough drafts that she must restyle before a client meeting. Claude's Excel, PowerPoint and PDF Skills target finished business documents. The Claude Cookbook notebook "Claude Skills for financial applications" (October 15, 2025; Anthropic Python SDK 2.0.0 or later, `claude-sonnet-5-5`) describes the documents that they generate as professional-grade and immediately usable in business contexts. They are the same Skills that power Claude Creates Files, which lets Claude create documents directly in the interface.

To use them from Python, Priya selects the Skill ID `xlsx`, `pptx` or `pdf` and states the presentation she wants in the prompt. The notebook's own prompts do so with lines such as "Professional formatting with headers and borders." for Excel, "Clean, data-focused design." for PowerPoint, and "Format as a professional technical document." for PDF.